When Claude can't retrieve a URL, control the screen, take a screenshot into Cowork, or open a built-in browser during a local Claude Code or Cowork session, the cause in a Claude Enterprise organization can be the HIPAA configuration. This organization setting, which puts local sessions under the Business Associate Agreement (BAA), removes web fetch, computer use, screenshot capture, the built-in browser of Cowork and the Code tab, and Claude Desktop's developer mode. An Owner has no switch to restore them. Developers can nonetheless view a local development server through the Code tab's Preview pane.